**My MCP server is serverless and keeps no state between requests. How would event delivery even work?**

Offer the poll delivery mode of MCP Events, the Beta Model Context Protocol extension. In poll mode the server holds no per-client state, which suits stateless and serverless servers as well as simple clients. The client calls `events/poll`, starting with a `null` cursor (meaning "start from now"):

```
Client -> Server: events/poll {name, arguments, cursor: null}
Server -> Client: {events: [], cursor, nextPollMs}

(client waits nextPollMs)

Client -> Server: events/poll {name, arguments, cursor}
Server -> Client: {events: [occurrence], cursor, nextPollMs}
```

`nextPollMs` is the interval your server recommends. The client waits that long, then polls again with the cursor it got back, and each new event comes in the `events` list as an occurrence.